Phone numbers and contacts for AI voice agents can be organized from a chat assistant. For numbers, the tools are `attach_phone_numbers_to_agent_pooling` and `detach_phone_number_from_agent_pooling`. Phone books are handled by `create_phone_book` and `delete_phone_book`, and a new contact is added with `create_contact`. These five tools are among those offered by the Synthflow connector, the Claude marketplace listing that connects an assistant to a user's Synthflow workspace.